**Refusal logging that assumes one shape**

Tomasz maintains a tutoring site in PHP that calls Claude through the beta API. Whenever a reply ends with extra details about why it stopped, his logger treats them as a refusal and reads the refusal's fields straight away. He is about to upgrade the library and wants to know whether that shortcut still holds.

It does not hold from version 1.25.0 of the Anthropic PHP SDK (2026-12-22). In that release `stop_details` in the beta types became a union, meaning a value that can be one of several types, and the release added `schema_enforcement_failed` to those types. A `stop_details` value is therefore not necessarily a refusal. Tomasz adds a check on the type of `stop_details` first, and he reads a refusal's fields only when the type shows that it is a refusal.